After a merger, a logistics firm's incident-report summarizer has to move from Amazon's cloud to Microsoft's. The job runs in bulk, and part of it resends declined reports to a different model. The engineer planning the migration asks whether that approach is available on the new host and whether it is experimental there.

Anthropic lists its pattern for retrying refused requests in Claude Message Batches as stable on all of these platforms:

- Claude API
- Amazon Bedrock, including bedrock-runtime
- Claude Platform on AWS
- Claude Models on Google Cloud, both Anthropic managed and Google managed
- Microsoft Foundry

Both ends of his move, Amazon Bedrock and Microsoft Foundry, are covered with stable status. The pattern collects results that are `succeeded` with stop reason `refusal`, recovers each request by `custom_id`, and sends it to another model, since batches have no server-side fallback.